On Slack Enterprise Grid, an earlier Claude in Slack install can lose its connection, and `@Claude` then stops responding in every workspace. The fix begins with a reinstall that refreshes the app without uninstalling it. After that, send `@Claude connect` again in a channel of the workspace, and use the new code to pair the workspace with Claude Tag.